Customers, merchants, products and items in Tabs are covered by nine tools for AI assistants such as Claude. Products have `products_list` and `products_get`, and items have `items_list` and `items_get`. Merchants are served by `merchants_info_get` and `list_merchants`, while the customer tools are `customers_list`, `customers_get` and `customers_contacts_list`. Each of the nine is part of the Tabs MCP connector, which works through the Model Context Protocol.